`pause_turn` as a stop reason leaves a turn unfinished on a Claude API message thread (beta), and the API rejects a new `user` message until it resumes. Continue from the paused response with an empty list:

```json
"messages": [],
"thread": {"type": "continue", "previous_message_id": "<paused response id>"}
```

On a 404, replay the whole conversation, paused response included, in a new create request. The SDK thread helper handles both steps when you call `send()` with no messages (`Send()` in Go and C#, `send_message()` in Ruby). Different steps apply if the request enables Resumable Messages (beta).